**Q: My Claude Code statusline script shows the workspace, but can it see the extra folders I attach with `/add-dir`?**

It can on version 2.1.47 or later. That release, dated February 18, 2026, added a field called `added_dirs` to the statusline JSON, the data that Claude Code makes available to external statusline scripts. The field sits in the `workspace` section of that JSON and exposes the directories that were added through the `/add-dir` command. Have your script look for `added_dirs` under `workspace` rather than at the top level. If the field is missing, run `claude --version`, because releases before 2.1.47 didn't include it.